# Support reply: "Nobody touched our deployment, so why is it refused?"

Thanks for sending the output. The lines `This plan cannot be applied:` and `refusing to apply` mean that `ant apply`, the `ant` CLI command that syncs Claude API resources with your files, believes a tracked resource was edited, archived or deleted outside those files. By default it does not overwrite such changes. The reason is printed after the first of those lines. For a deployment, there are three candidates.

First, your CLI version may be at fault. Some older versions read the `async_tools` field in the deployment response as an edit and refuse a deployment that no one changed. Updating to CLI 2.18.0 or later avoids this.

Second, the pause state may have changed. Pausing a deployment and unpausing it both count as outside edits. No person has to be involved, because the server can pause a deployment automatically after a failed run. From 2.18.0 on, the command refuses any deployment that was paused or unpaused since its last apply, including one that the server paused.

Third, someone may really have edited it, for example in the Claude Console.

`--force` clears the refusal by overwriting the edit, or by creating a replacement for a resource that was archived or deleted. Please observe three cautions:

- Check first that nobody made other changes to your resources, since the flag overwrites those too.
- Pass it for that one apply only, and repeat the check each time a refusal comes up.
- Don't expect it to resume anything. A paused deployment is still paused after a forced apply.

```bash
ant apply --force
```